**Decision guide: schedule, budget and async tools on an Anthropic Terraform deployment**

The `anthropic_beta_deployment` resource in the Anthropic Terraform provider configures an agent to run autonomously. Three optional arguments change how its sessions start, spend and respond.

**Should it run on its own timetable?** Set `schedule` to have the deployment fire automatically on a recurring cron schedule. An expression and a timezone are both required whenever `schedule` is present.

**Does each session need a spending limit?** Set `budget`, an enforced ceiling that is stamped onto every session when that session is created. Its amount is in cents, so "500" means $5. The limit is per session and does not span runs. Omitting `budget` leaves sessions uncapped.

**Can the agent accept a budget?** The model of the deployment's agent must have a public list price. If it does not, the request is rejected. Where a multiagent roster is involved, the whole roster is validated again each time a fire copies the cap onto a session, and that check fails closed in the same way.

**Should the agent stay responsive during tool calls?** The `async_tools` argument decides whether the agent can keep working and answer messages while its tool calls run, and it applies to each session created from the deployment. A new deployment starts as `disabled`. Choosing `enabled` produces a 400 response if any model the agent can use lacks support for async tools. To switch the feature off later, set it to `disabled` explicitly, because deleting the attribute keeps whatever value is current.